**So I tuned `max_tokens` and our monthly cost forecast pretty carefully on Claude Haiku 4.5, and I'd hate to redo it. Since the old `max_tokens` values are still accepted on Claude Haiku 5.5, can I leave all my numbers alone?**

The values stay valid, but they need another look. Claude Haiku 5.5 uses the newer tokenizer of Claude 4.7 and later models, which counts the same input text as approximately 30 percent more tokens than Claude Haiku 4.5, with the exact increase depending on the content. Anything you measure or budget in tokens changes: prompt counts, `max_tokens` and cost estimates. Recount the prompts first, then update the limits and the forecast. Thinking tokens also count toward `max_tokens` on Claude Haiku 5.5, so a small limit can stop after a `thinking` block and before any text.